**fysigo-mcp**

`fysigo-mcp` is a component of the Fysigo plugin in the Claude marketplace, and it is marked "18+ only." Its purpose is running a Fysigo coaching practice through the Fysigo MCP server. The component's description says to use it when the Fysigo tools are connected and a coach or member makes a request, for example to build, change, assign, review or log a training program.